Versions 0.1.0 and 0.2.0 of `Anthropic.Foundry`, the Anthropic C# SDK's Foundry package, were reported with identical feature lists. Version 0.1.0 was dated 2025-12-01 and version 0.2.0 was dated 2025-12-10. Each one recorded the addition of the Foundry client and of additional client methods for positional parameters.